**Confirming a change against the running app**

To confirm that a code change behaves as intended by actually building and running the app, with no fallback to tests or type checks, use Claude Code's bundled `/verify` skill. If the aim is to see a change working, with the app launched and driven for you, the bundled skill to type is `/run`. Both come with Claude Code.